Teams that need both structured and flexible data access have the option of using two S&P Global offerings together. One of them is S&P Global - Deterministic Retrieval. The other, whose Claude marketplace listing states that the two can be used alongside each other, is the Kensho-built plugin S&P Global - Adaptive Retrieval.